**What an admin prepares before connecting Claude Desktop to an AWS-billed workspace**

Before Claude Desktop on 3P (Claude Desktop configured for third-party inference) can reach Claude Platform on AWS, there is work per device, per workspace and per account. Every device must run version 19.9903.0 or newer of Claude Desktop. The workspace must exist, and the admin looks up its ID and region by opening **Claude Platform on AWS > Workspaces** in the AWS Console. Finally, one feature is enabled a single time for the whole AWS account: outbound web identity federation.